**Questions from an engineering lead about retro prep in Claude Cowork**

*What can Claude Cowork produce at the end of a sprint?*
From a closed sprint cycle and the team's chat channels, it drafts a retro covering what shipped, what slipped and which themes to discuss, plus a separate handoff with what the next on-call rotation needs to know. Claude Academy lists this as an engineering use case of 10 minutes.

*Which skill writes which document?*
Both come from the Engineering plugin. The on-call handoff is written by `/standup`, working from the week's alerts and pages. The retro is drafted by `/tech-debt`, working from the closed cycle and the team channel.

*How do I make the draft sound like ours and easier to check?*
Place an example you like in the working folder so that Claude matches its structure and voice. Adding "flag anything you're not confident about" to the prompt shows you where to look first during review.

*Can it run without someone starting it each sprint?*
Yes, as a scheduled task. Open Scheduled in the sidebar, or ask Claude directly:

```
Set up a scheduled task for every Friday at 3pm: run /tech-debt on the cycle that just closed and /standup on the last two weeks, write both to Platform/retros/<sprint>/, and post the handoff to #oncall-platform.
```

*Can other squads use our version?*
A customized `/tech-debt` skill can be shared with teammates. It already knows your template, tracker and channels, and how you distinguish a theme from a status update, so squads prepare retros identically and handoffs read consistently org-wide.